**Comparison: the CHOP, DAT and COMP skills in the TouchDesigner plugin**

The TouchDesigner plugin for Claude contains Tdmcp, which runs on the user's own computer, along with six skills. Three of the skills are td-general, td-build-planning and td-colab. The remaining three are each tied to a kind of thing a user creates in TouchDesigner: CHOPs, DATs or COMPs.

| Skill | Subject | Topics named | When to use it |
|---|---|---|---|
| td-chop-family | Building CHOP chains | Audio, LFOs, animation, data-driven control | Creating CHOPs, or driving parameters from CHOPs |
| td-dat-family | DAT operations | Table data, Python callbacks, parameter execute, CHOP execute | Creating or populating any DAT |
| td-comp-architecture | Component design | baseCOMPs, extensions, custom parameters, parent shortcuts, modularity | Creating COMPs, or structuring projects |

Each skill has two stated triggers, and in every case the first is creation. The second trigger differs. For td-chop-family it is using CHOPs to drive parameters. For td-dat-family it is filling a DAT with content. For td-comp-architecture it is organizing the project as a whole.

Some terms appear under more than one skill, so the names can mislead. CHOP execute is listed under td-dat-family, even though it has CHOP in its name. Parameters show up in all three descriptions: td-chop-family deals with driving them from CHOPs, td-dat-family lists parameter execute, and td-comp-architecture lists custom parameters.